Projection consensus is defined in `calculation-standards.md`, the calculation reference of the pitch-deck skill in Anthropic's Pitch Agent plugin (repository anthropics/financial-services). The method applies the consensus compound annual growth rate (CAGR) to the midpoint of the market-size range. The file's example grows the midpoint for 6 years at each end of the CAGR consensus:

```
Size range: $15-22bn → Midpoint: $18.5bn
CAGR consensus: 16-17%
At 16%: 18.5 × (1.16)^6 = $45.1bn
At 17%: 18.5 × (1.17)^6 = $47.5bn
Consensus projection: $45-48bn
```